Consider a travel app that keeps lightweight text tasks on the device but wants Claude for planning a long itinerary. Its own code makes that call each time it creates a session: one session is handed Apple's on-device model, and another is handed Claude. Whatever model the app supplies is the one that session works with. The session type is `LanguageModelSession` from Apple's Foundation Models framework, and the Claude option comes from the beta Swift package Claude for Foundation Models.